The server for a dental-supply ordering assistant was customized heavily in its first year. Now the developer wants built-in daily reviews that flag risky agent sessions, and she needs to know whether any earlier decision blocks them.

Risk detection in self-hosted Claude Managed Agents isn't available in three setups, so she audits for each:

1. The deployment uses your own authorization service.
2. The server is set up for several tenants.
3. The server is set up to reject calls with no workspace.

Any one of these rules the feature out. Her server delegates permissions to an in-house authorization service, so risk detection isn't available there while that remains in place.

Forcing the setting is risky in the second case: with `serve: true` set explicitly under `risk_detection`, a server set up for several tenants doesn't start.